# A daily upload allowance that runs out early

A landscaping company wants to cap each employee at twenty uploads to Claude per day. Its developer adds one to a counter for every upload request that reaches the company's screening service, and staff get blocked after far fewer documents.

That service is an AI security server for Inference hooks, available only to Claude Enterprise organizations. With file checks (beta) on, Anthropic sends it a file frame, a request describing an upload, and frames don't map one-to-one to files. The same file can arrive more than once in separate frames, each with its own `request_id` and its own allow or deny verdict. A document attached in a chat or project can produce two frames, and nothing links them. Uploading the same file again produces yet another. The counter therefore measures frames and can't enforce a per-file allowance.